A successful response does not prove that a compacted history was rebuilt correctly. Claude may be working without any summary because a later request omitted the signed summary block, or it may be receiving already-summarized messages a second time because they were left behind that block. The Claude API can accept both requests without raising an error. These are the two silent mistakes possible when swapping in the `compaction` block from on-demand compaction (beta `compact-2026-09-04`).